# Tabletop exercise: backing out of a new CA on Docker Compose

**Premise.** A team runs a Claude Enterprise MCP tunnel on Docker Compose with a first host and one added host. It supplies its own certificate authority (CA) and key. The new CA is deployed, neither CA is revoked, and the team wants the old one back.

**Round 1: is it allowed?** The old CA has to be active with more than 90 days left. The setup component issues 90-day server certificates and refuses a CA that expires sooner. With 200 days left, play on. With 60, the exercise ends.

**Round 2: where are the old files?** The deploy command replaced them in `data/own-ca/`. The team saved the old `ca.crt` (read with `sudo cat data/own-ca/ca.crt`) and the old `ca.key` in its secrets manager before the command's first run, the only time that backup is taken. The pair is kept until the old CA is revoked.

**Round 3: reissue.** On the first host, in the deployment directory, point `/path/to` at the old CA's files:

```bash
sudo install -m 0400 -o 65532 -g 65532 /path/to/ca.crt /path/to/ca.key data/own-ca/ &&
  docker compose run --rm -T setup
```

**Round 4: check and reload.** Repeat the certificate check with the old `ca.crt`. Then rerun `docker compose logs --since 1h mcp-proxy` until `TLS certificate reloaded` appears with a time after this setup run. Two minutes without the line means creating the proxy and tunnel client containers again. Copy the reissued certificate to the added host.

**Round 5: clean up.** Rounds 3 and 4 must finish before anyone revokes the new CA, and the old CA stays unrevoked. Only then is the unused certificate revoked. A Helm team would instead reset `certificates.caSecret` to the old name, and would also delete the new Secret at the end.